After marking her system prompt for reuse, the developer of a home-repair advice chatbot on the Claude API expected her requests to get smaller. They did not, so she started writing code to leave earlier turns out on the assumption that the server would remember them.

She has misread prompt caching. Caching does not stop the resending. Every turn still carries the system prompt, the tool definitions and every prior turn. What changes is the price: everything already cached is billed at the model's cache-read rate instead of the base input rate. That rate is a small fraction of base input and differs by model.

She drops the omission code and keeps sending the full conversation. To judge whether caching works, she looks at spend and at how much input remains uncached, with the rate for her model taken from Anthropic's Pricing page.